**I'm starting a new spend dashboard this week. A colleague told me `/v1/organizations/cost_report` is the endpoint to build on for Claude API costs. Is that still right?**

Not for a new project. `GET /v1/organizations/cost_report` is part of the legacy Usage and Cost API, and a new integration that reports Claude API costs should use `GET /v1/organizations/analytics/cost`, which belongs to the Usage and Cost Analytics API.

If your colleague's team already runs code against the legacy cost report endpoint, that integration can be moved over. Anthropic has a guide for this called "Migrate from the Usage and Cost API". Your dashboard has nothing to migrate, so start directly on the analytics endpoint.